**Recommended Modernization Pattern**

The Recommended Modernization Pattern is the closing part of `ASSESSMENT.md`, the report written by the code-modernization plugin's modernize-assess command. Claude picks exactly one of six patterns for the legacy system: Rehost, Replatform, Refactor, Rearchitect, Rebuild or Replace. The choice comes with a one-paragraph rationale and with the plugin command that the recommendation routes to, so the assessment says which command follows from it.